**Exercises with answers: interpreting file frames**

These exercises concern the file frame, the request that Inference hooks (Claude Enterprise only) sends to an AI security server for an upload covered by the beta file checks.

**1.** A small document arrives with `sensitivity_labels` of `type` `unreadable` and `reason` `too_large`. Should an Owner raise **Largest file size (MB)**?

*No. The reason refers to label data, or the structure holding it, taking more than the read allows. A file over the size limit can be refused with no frame at all.*

**2.** Does every file in an older binary Office format give `legacy_binary`?

*No. That reason appears only when no label could be read. A readable label gives `found`.*

**3.** Can `encrypted` be used to count all protected uploads?

*No. It means encrypted or rights-protected, but not every such file gives it. `damaged` is a separate reason, for damaged files.*

**4.** Is this label valid?

```json
{
  "type": "mip",
  "label_id": "33333333-3333-3333-3333-333333333333",
  "entra_tenant_id": null
}
```

*Yes. `"mip"` marks a Microsoft Purview Information Protection label, and `label_id` is a lowercase GUID without braces. `entra_tenant_id` takes the same form, or `null` when the label doesn't name exactly one tenant as a GUID.*

**5.** `content` is `not_sent` with `reason` `not_supported`. Would turning on **Send file content** change that?

*That reason points to an upload route that doesn't send content. `not_enabled` is the one that reflects the organization's setting, and `null` means neither fits. Labels are reported independently of `content`, and the server decides from the rest of the frame.*

**6.** An upload went through and no frame arrived. Give two explanations.

*No file check covered it, or Anthropic had to send content, couldn't read the file, and **Failure handling** decided it.*